`client.Files.Upload` uploads a file in the Anthropic Go SDK (anthropic-sdk-go). The method accepts a `context.Context` followed by an `anthropic.FileUploadParams` value, and it sends POST /v1/files. Its return values are a pointer to an `anthropic.FileMetadata` and an `error`, so the result of an upload is the file's metadata.

```go
// Signature
client.Files.Upload(ctx context.Context, params anthropic.FileUploadParams) (*anthropic.FileMetadata, error)
```